`clear_at_least` is a parameter of Claude API context editing, the feature that clears old tool uses or thinking from a conversation. It sets the minimum amount a clear must remove, so a clear is skipped unless it removes enough to be worth the cache write it causes. Pair it with a trigger set high enough that clears stay infrequent. The goal is a few large batches of clearing over the life of a conversation instead of a clear on every turn.